The product owner of an aquarium's visitor Q&A kiosk doesn't write code, and she keeps messaging the developer to ask whether the company's bucket is in order. He wants to point her to a screen.

For customer-owned storage with Enterprise Frontier Safeguards (EFS, in beta), the Claude Console lists every bucket's status. The steps are short:

1. Open the Data retention page at https://platform.claude.com/data-controls/retention.
2. Select **Organization** at the top.
3. Find the bucket under **Storage destinations** and read its status.

The label is one of **Needs setup**, **Ready**, **Active**, **Failed last check**, **Draining**, or **Deleting**. He should add one caution to his instructions: the status can miss a failure. If Anthropic's daily check is inconclusive, neither the status nor the last-checked time changes, even when the bucket has stopped working. For Amazon S3, new objects under `slab/` or `safeguards-data/slab/` during requests are the signal to watch.